**Q: Before I sink an afternoon into my broken Zoom Meeting SDK join, are there a few fast sanity checks I can run?**

There are three, listed as "quick probes" in the Meeting SDK preflight runbook of the partner-built Zoom plugin in Anthropic's knowledge-work-plugins repository.

Check that the signature endpoint returns JSON containing a non-empty signature. Next, look at what the join call gives back when it fails: it should return actionable SDK errors, not a generic 404 HTML page. Finally, open the browser console and confirm it shows no obvious mixed-content or CORS blocks. The runbook is meant to be used before deep debugging, and these probes are one of its steps.